Someone who wants Claude to turn a description or a file into a Jotform form, or into a graded quiz, can find a plugin for that job in the Claude marketplace. Working with forms depends on connecting a Jotform account, and it covers the forms that the user is able to access. The plugin is called Form Creator, and its listing is at claude.com/marketplace/plugins/form-creator.